**Q: When Claude asks my MCP server for its skills, what does a single item in the list look like?**

Each entry in a `skills/list` result describes one skill and has three members: `uri`, `frontmatter`, and `resources`.

```json
{
  "uri": "skill://pdf/SKILL.md",
  "frontmatter": { "name": "pdf", "description": "Fill PDF forms" },
  "resources": [
    {
      "uri": "skill://pdf/SKILL.md",
      "digest": "sha256:ee6024f82b2b67a88a67e49b6a8e90d82ce5084f5e5df5cb26c7a3c6d392b3ae",
      "size": 89
    }
  ]
}
```

The `uri` is the address of the skill's `SKILL.md` file. Claude compares it as an exact string, so spell it identically wherever it appears. The `frontmatter` object has the same fields and values as the frontmatter in `SKILL.md`. The `resources` array lists each file in the skill's folder once, `SKILL.md` included, with its digest and byte count.